**No web tools and an empty egress list**

An administrator of Claude Desktop on third-party (3P) who wants the built-in web tools off and no egress hosts listed sets `disabledBuiltinTools` to `["WebSearch","WebFetch"]` and `allowedEgressHosts` to `[]`. The egress key is spelled `coworkEgressAllowedHosts` on a Claude apps gateway or before version 19.28495.0. The same example configuration points `otlpEndpoint` at the organization's collector and gives `allowedWorkspaceFolders` this value:

```json
[{"path":"~/Documents/Claude"},{"path":"~/Claude/Projects"}]
```

All four choices come from the Locked down security profile.